An organization whose developers use Claude Code through Amazon Bedrock, Google Cloud's Agent Platform, Microsoft Foundry, Claude Platform on AWS or a similar third-party provider can limit model choice with the `availableModels` setting. Claude Code has two ways to deliver that allowlist, one being server-managed settings from the admin console. For sessions on third-party providers, the administrator should choose the other one and ship the list through MDM or managed settings files.